An operations lead at a crypto payments startup notices many outside addresses in TRES that have no name attached. He wants a clean list his team can label, ordered by how active each address is.

The TRES Finance plugin for Claude Code covers this with `tres-export-3rd-party-contacts`. The skill pulls unidentified external addresses from `accountTxsSummary`, deduplicates them and sorts them by activity. It then builds an XLSX workbook with two tabs: an import-ready Contacts tab and an Address details tab. The workbook is meant for labeling and re-import into TRES. Once the team has filled in names, the plugin's `tres-import-contacts` skill imports labeled contacts from an XLSX or CSV file.